A US business that picks up one of these calls hears at the start that the caller is an AI assistant and that the line is recorded. Both statements open each call placed through PlaceCall, the plugin in the Claude marketplace that phones businesses on a user's behalf to book a table, confirm hours or ask a question.